System prompt flags such as `--append-system-prompt` have a delayed effect when they accompany `--resume` or `--continue` in Claude Code. By default the conversation already holds a prompt recorded on its first request, so changed flag text waits until the conversation is compacted or a new conversation begins.

```bash
claude --append-system-prompt "Always use TypeScript"
claude --continue --append-system-prompt "Always reply in French"
```

On the second launch, requests still carry the TypeScript instruction until compaction. Adding `--system-prompt-snapshot off` makes Claude Code rebuild the prompt on every request instead.